**Adaptive thinking can skip thinking on Claude Sonnet 5.5**

Adaptive thinking, set with `thinking={"type": "adaptive"}` in the Claude API, lets Claude Sonnet 5.5 decide how much to reason for each request. At lower effort levels, chosen through `output_config={"effort": ...}`, the model may decide that a problem needs no thinking at all, and the response then has no `thinking` block. The Claude Cookbook extended thinking example ran one five-talk scheduling puzzle at four levels and measured the thinking summary: `"low"` returned 0 characters, `"medium"` returned 0, `"high"` returned 423 and `"xhigh"` returned 813.